Date filters are the four time-based search modifiers listed by the slack-search skill, a part of the partner-built Slack plugin in the GitHub repository anthropics/knowledge-work-plugins:

- `before:YYYY-MM-DD` matches messages before a date.
- `after:YYYY-MM-DD` matches messages after a date.
- `on:YYYY-MM-DD` matches messages on a specific date.
- `during:month` matches messages during a specific month, for example `during:january`.

The first three take a year-month-day date, while the last takes a month name.